**Q: Our finance team wants help with analysis, spreadsheets, and board decks. Is Claude Fable 5 mostly a coding upgrade, or does it help with office work as well?**

Enterprise workflows are one of the specific areas where Claude Fable 5 improves on Claude Opus 4.8, so the gains reach beyond code. On financial analysis, spreadsheets, slides, and documents, Claude Fable 5 produces professional-grade output. It also follows the instructions it is given and stays within the scope of the task. Your team's three use cases, financial analysis, spreadsheet work, and slide decks, all fall within those categories.